**Per-message effort next to another system message**

A per-message effort message is a `system` entry in `messages` with empty `content` and a level in `output_config.effort`. The feature is a Claude API beta on select models. When this message is adjacent to a `system` message that does have content, the placement rules for mid-conversation system messages apply to the pair. Each of the two must satisfy those rules, including the empty one.